**When the card is charged, and for how much**

No card charge happens until a booking is confirmed, the displayed figure is the full amount due, and a changed price prompts a question to the traveller before anything proceeds. These are commitments that LetsFG makes in the listing for its Claude marketplace plugin, through which users find and book a flight or a hotel room.